**`claude gateway`**

The Claude Code CLI command `claude gateway` starts the Claude apps gateway server, which is self-hosted. Its audience is administrators who deploy SSO (single sign-on) and policy in front of Claude Code. The `--config` flag is required and has to point at a `gateway.yaml` file.

```bash
claude gateway --config gateway.yaml
```